A business owner selling his distribution company knows about a serious problem in the business and asks his adviser to leave it out of the document for buyers. He also wants the earnings figures adjusted to remove some unusual costs, without drawing attention to the change.

The cim-builder skill, in the Investment Banking plugin of Anthropic's anthropics/financial-services repository, takes a position on both requests. It calls the Confidential Information Memorandum (CIM) a sales document and says to "lead with strengths, but don't hide material issues (buyers will find them in diligence)". His company's strong points can come first, but the material problem should not be concealed, because buyers will discover it when they investigate the business.

On the adjusted figures, the skill says financial normalization and pro forma adjustments should be clearly labeled and explained. Each removed cost should appear as a marked adjustment with its explanation.